**One rate for timing, another for quantity**

A busy week should be allowed to move up the warning that an item is running out, but it shouldn't inflate two months of purchasing, since that ties cash up in excess stock. So the run-out timing follows whichever daily rate is greater, 7-day or 28-day, while the amount to purchase always rests on the 28-day figure. Each line of the recommendation identifies both rates. Anthropic's Small Business plugin applies this split in its inventory-planner skill.